Phase 5 (Component Implementation) of `/plugin-dev:create-plugin` pairs each kind of Claude Code plugin component with a plugin-dev skill that Claude is told to load before building it. Skills call for skill-development, agents for agent-development, and hooks for hook-development. MCP (Model Context Protocol) work uses mcp-integration, and settings use plugin-settings. One pairing carries a condition: command-development, which goes with the legacy `commands/` format, is loaded only if the user explicitly requests that format.